**A startup warning on WSL with local and HKCU policy skipped**

On v2.1.282 or later, Claude Code on WSL may ignore both `/etc/claude-code` and HKCU and show a warning at startup that names a settings key. One cause is an unrecognized value for the Windows-inheritance switch in an admin-controlled Windows source. Claude Code treats that source as an admin document that is present and treats the Windows policy chain as on. Recognized values are `true` or `false`, quoted or unquoted, plus `null`, which removes the key. Correct the value of `wslInheritsWindowsSettings`:

```json
{"wslInheritsWindowsSettings": true}
```